Match recaps at an amateur soccer results site come from daily bulk Claude jobs. A script that searches the job history for a particular run reports "not found", even though the editor knows that the run happened.

The script uses the Anthropic Python SDK to list Message Batches (asynchronous groups of Messages API requests), and it reads `.data` on the returned object. That attribute contains only the current page's items, so jobs on later pages never reach the search. Looping over the returned object itself auto-paginates and yields everything:

```python
# One page only
for batch in client.messages.batches.list(limit=20).data:
    print(batch.id)

# All pages
for batch in client.messages.batches.list(limit=20):
    print(batch.id)
```

Removing `.data` fixes the search. The pitfall isn't limited to batches. It applies to any `list()` call in the Python SDK when the code wants the full set.